Where a Microsoft Foundry deployment is hosted changes which Claude models can operate a desktop. With Azure hosting, the choices outside beta are Haiku 5.5, Sonnet 5, Sonnet 5.5, Sonnet 5.6, Opus 4.8, Opus 5, and Opus 5.5, while Haiku 4.5 is offered in beta. Claude Fable and Claude Mythos models are not on the Azure-hosted list, and neither is Claude Opus 5.6. These statuses are for the computer use tool on the Messages API.